Prefetching and bigger tool-result pages both trade input tokens for fewer calls in a Claude API agent. Prefetching puts the result of a known first tool call into the first user turn, and bigger pages return more rows per lookup. Each adds tokens to the requests, which is the opposite of the latency lever of sending fewer tokens on each call. The benefit is that the agent makes fewer calls and pays time to first token (TTFT), the wait before any response appears, fewer times.